SDK coverage for the tool runner goes beyond Python, TypeScript, and C#. Anthropic's Go SDK, Java SDK, PHP SDK, and Ruby SDK include it as well, for a total of seven languages. The tool runner is a beta feature that executes tools when Claude calls them, handles the request/response cycle, and manages conversation state.